Tracking what a Python Agent SDK session is doing between turns depends on messages that may arrive after the turn's `ResultMessage`. A loop over `receive_response()` ends at that result and can miss them, so use `receive_messages()`. The messages are `SystemMessage` objects with the subtype `session_state_changed`, and the state is stored in `data["state"]`. Turn them on by setting `CLAUDE_CODE_EMIT_SESSION_STATE_EVENTS=1`.

```python
def session_state(message):
    if isinstance(message, SystemMessage) and message.subtype == "session_state_changed":
        return message.data["state"]
    return None
```